If Anthropic has already fixed a tool's name, schema and the pattern in which Claude uses it, yet the developer's own harness still has to carry out each call, that Claude API tool is a client-side tool. Anthropic supplies reference implementations for this group. If instead the developer lists the tool in `tools` and executes nothing, because everything runs on Anthropic infrastructure, the tool is a server-side tool.